An infrastructure consultant named Aisha has defined a client's access group in Terraform and now wants to grant it permissions from the same file. She notices a list of role identifiers on the resource and considers filling it in.

That list cannot be written. In the Anthropic Terraform provider (public beta), the `anthropic_rbac_group` resource has an attribute `role_ids`, a List of String containing the RBAC Role IDs attached to the RBAC Group (RBAC stands for role-based access control). It appears among the read-only attributes because role attachment is managed in the admin settings and is read-only on this API.

The work therefore splits in two. Aisha creates and names the group through Terraform, someone attaches roles to it in the admin settings, and `role_ids` then reports which roles are attached.